Would a 600k-word body of text fit within 1M tokens? By the rough estimates, it would on Claude models that predate the current tokenizer, where 1M tokens holds about 750k words. It would not on the newer tokenizer, where 1M tokens comes to around 555k words, or 2.5M Unicode characters. That tokenizer is the one introduced with Claude Opus 4.7.